**Practice problems: stored but not visible on the Security posture page**

These exercises concern attestations on the Security posture page in claude.ai. An attestation records how an organization stands on a security control, and Anthropic stores it as fields plus a comment, the written answer saved with it.

**Problem 1.** Security posture has been turned off for an organization. An administrator wants to clear an old attestation on the page. Is that possible, and does the attestation still exist?

*Answer.* It exists, with fields and comment kept. Nobody can see or clear attestations or comments on the page while the feature is off or not available to the organization.

**Problem 2.** A comment was saved, and later a data-handling setting that blocks comments began to apply. The page shows no comment. What happened to it?

*Answer.* Anthropic still stores it, and the page hides it. If someone attests to that control again, the page usually refuses to save in order to protect the comment.

**Problem 3.** In the same case, which actions put the hidden comment at risk?

*Answer.* Clearing the attestation deletes it. Attesting again can delete it when the save is not refused. Any attestation that predates the setting might carry a hidden comment, so an organization that might need the text should contact its Anthropic account team before doing either.

**Problem 4.** Someone clears an attestation and an error occurs. Is the comment certainly deleted?

*Answer.* No. Storage normally lasts until the attestation is cleared or Anthropic deletes both parts along with the organization, but an error while clearing or replacing might leave the comment stored.